**Std. Form 20A for ordering Claude in California**

Std. Form 20A, the Statewide Telecommunications/IT Order Request, is the form a buyer completes to order Claude through the California Department of Technology's Statewide IT Shared Services (SITeS) program. Its electronic version is at cadtprod.service-now.com/ostp. The buyer lists only the SKUs it needs from Exhibit B of the contract, found on pages 25–26. One step comes earlier: submitting a Contact Sales form to start working with Anthropic's public sector team, which helps right-size the order and answers product questions.